The video-rendering guide for the Zoom Video SDK for Web is a file in the `video-sdk` skill of the partner-built Zoom plugin for Claude, kept in Anthropic's `knowledge-work-plugins` GitHub repository. It explains how to display participant video in a web page. The first of its key points is to render with `attachVideo()` and never with `renderVideo()`, which the guide says is deprecated. The `attachVideo()` method belongs to the media stream and returns an element that the app appends to a container:

```javascript
const element = await stream.attachVideo(userId, VideoQuality.Video_360P);
container.appendChild(element);
```